An obituary-writing service wraps its Claude API call in an exception handler, expecting to be alerted whenever a memorial page can't be read. The alert never fires. When the web fetch tool fails, the API still answers with HTTP 200 and describes the problem in the response body, and Claude (here `claude-opus-5-6`) receives the error result and continues the turn.

The place to look is each `web_fetch_tool_result` block in the response's content. Its `content.type` is `web_fetch_result` after a successful fetch and `web_fetch_tool_result_error` after a failed one, with an `error_code` beside it:

```json
{
  "type": "web_fetch_tool_result",
  "tool_use_id": "srvtoolu_a93jad",
  "content": {
    "type": "web_fetch_tool_result_error",
    "error_code": "url_not_accessible"
  }
}
```

Triggering the alert on that field catches failures that the status code doesn't show.